`--max-items N` sets a ceiling on how many results an auto-paginating list endpoint returns in total through the Anthropic CLI (`ant`). It should not be confused with `--limit`, which is only the server page size.

```sh
ant beta:agents list --max-items 10 --format json
```

The explicit format is needed at a terminal, where a list with no `--format` opens the interactive `explore` interface, which ignores `--max-items`.